Error handling and retry logic, queue/event design, caching strategy, the design of the data model, and the design of API endpoints (REST, GraphQL, gRPC) are all handled at the same point in one design framework. That point is the Deep Dive, the third of five steps laid out by the `system-design` skill in the Engineering plugin, which Anthropic publishes in its anthropics/knowledge-work-plugins repository.